Macrobond Assist is a plugin listed in the Claude plugin marketplace at claude.com/marketplace/plugins/macrobond-ai-datafeed-mcp, where it can be added to Claude. Its listing says that it connects Claude to 290M+ licensed macroeconomic time series. The stated aim of that connection is trusted data discovery, retrieval and analysis carried out directly from AI workflows.